Suppose someone changes the Claude Desktop configuration after your pipeline has read it. If your write includes `expected_version`, set to the `version` you read, that number is now out of date and the Admin API endpoint `https://api.anthropic.com/v1/organizations/desktop_config` fails the write with `409`. The remedy has two steps: fetch the configuration once more, then make your edit again on top of it. Omitting `expected_version` removes this check, and the last writer wins.